Before building a weekly report on which roles can reach each connector, a data analyst at a retail chain has to tell his administrator which key to issue. The report will call List Connector RBAC Roles (`GET /v1/organizations/connectors/{connector_id}/rbac_roles`) in the beta Connectors API, and that endpoint accepts two kinds of credential:

- An Admin API key with either the `read:connectors` scope or the `read:org_audit` scope.
- A Compliance Access Key with the `read:compliance_org_data` scope, which is accepted only while the Compliance API is enabled.

An Admin API key scoped to `read:connectors` is enough for this call. Each request also sends `anthropic-beta: ce-connectors-2026-09-16`. The chain qualifies as a Claude Enterprise organization; Claude Platform (Claude Console) organizations and those with HIPAA readiness enabled have no access to the API.